Some retrieval systems must represent images or video as well as text, and in Voyage AI's lineup the embedding model for those three input types is `voyage-multimodal-3.5`. Other systems retrieve at the level of chunks (portions of a document) and of full documents; for that need, Voyage AI's model is `voyage-context-4`. Since Anthropic offers no embedding model, an application built on Claude obtains such vectors from an outside provider like Voyage AI.